**I remember sandboxes like this shipping with bare Python. Will Claude have to hand-roll clustering and plotting in the code execution tool?**

No, this one arrives stocked for analysis. The container behind the Claude API's code execution tool runs Python 3.11 with these libraries pre-installed:

- **Data science:** pandas, numpy, scipy, scikit-learn, statsmodels
- **Visualization:** matplotlib, seaborn
- **Math:** sympy, mpmath

A job that loads a table with pandas, clusters it with scikit-learn and draws the result with matplotlib or seaborn needs no setup from you. The limit is that the installed set is fixed. The container has no internet access, so Claude can't add another machine learning or charting package at runtime.